The 400 error ``a `tool_result` for a call made by a program`` in the Claude Messages API means that a result with `status: "running"` answered a call made by code that Claude wrote (programmatic tool calling). Such calls can't be async, so send a final result in its place. To avoid the error with a slow tool, omit the tool's `allowed_callers` field or set it as shown. Claude then calls the tool directly, and a direct call can be async.

```json
"allowed_callers": ["direct"]
```